With a vendor agreement due back before lunch, a junior contracts manager has only a couple of minutes to get a new review tool working. She needs to know what such a short setup would give her.

The commercial-legal plugin in Anthropic's claude-for-legal repository offers a 2-minute quick setup, chosen by answering "quick" after running `/commercial-legal:cold-start-interview`. According to the interview's preamble, it captures her role, practice setting, jurisdiction and playbook side, meaning whether she works on sales or purchasing contracts.

It also supplies working defaults for playbook positions, escalation thresholds, the LoL (limitation of liability) cap, indemnity direction and house style. Those five items are defaults rather than her team's own positions. She can upgrade at any time with:

```
/commercial-legal:cold-start-interview --full
```